Nadia is designing an internal admin panel and adds an on/off switch for whether people at Anthropic review activity in a new project area. She assumes any administrator may flip it either way.

The matching field in the Claude API is `inference_data_privacy.human_review` in Create Workspace (`POST /v1/organizations/workspaces`, beta organization API). It sets whether Anthropic's human review applies to the Workspace, through a `type` of `"enabled"` or `"disabled"`. Omitting it gives `enabled`, and it cannot be null.

```json
{
  "name": "Research",
  "inference_data_privacy": {"human_review": {"type": "enabled"}}
}
```

The value `disabled` needs Anthropic's approval, so Nadia locks the off position until the organization has it. The request needs `efs-2026-10-01` in the `anthropic-beta` header and an OAuth token or an API key belonging to a user or service account.